**Q: Server-side review for auto mode hasn't reached my Claude Code session yet. Any way to opt in early?**

On a direct connection to the Anthropic API, yes. Set this variable:

```
CLAUDE_CODE_AUTO_MODE_SERVER=1
```

It turns server review on in a session that doesn't have it yet, so Claude Code asks the server to check auto mode's actions within the session's model requests instead of sending its own classifier requests.

Two conditions apply. On a direct connection, the `CLAUDE_CODE_AUTO_MODE_SERVER` variable requires Claude Code v2.1.281 or later. It also doesn't turn review on if `CLAUDE_CODE_DISABLE_EXPERIMENTAL_BETAS=1` is keeping it off, so look for that setting if nothing changes.